At a board meeting, a food bank's treasurer asks who could end up reading donor records that staff put into Claude, and whether those records train a model. The executive director can answer for both Claude Team and Enterprise accounts. By default, donor, client and health data entered there is not used for training. Inside the organization, it is visible only to the staff it is shared with and to admins through limited routes, such as the organization-wide data export that the Primary Owner (the one top role per organization) can run. Owners and Admins can't browse conversations in the app. She should add that the food bank remains responsible for complying with the laws that apply to its data, as the Commercial Terms and the Data Processing Addendum set out.